**`id` and `tool_use_id`: the link between call and output**

`id` on a `tool_use` block identifies a tool call in an Inference hooks transcript, and `tool_use_id` on a `tool_result` block repeats that value to show which call the output belongs to. The link can be one to many. Async tools let an application answer a call right away and deliver the output after the conversation has moved on, and each delivery is its own `tool_result` block with the same `tool_use_id`. Inference hooks are offered to Claude Enterprise organizations only.